The definition of a user-defined Claude API tool consists of a `name`, a `description` and an `input_schema` written in JSON Schema. In the `get_weather` definition below, `location` is a required string, while `unit` is an optional string limited by `enum` to two values.

```json
{
  "name": "get_weather",
  "description": "Get current weather for a location",
  "input_schema": {
    "type": "object",
    "properties": {
      "location": {
        "type": "string",
        "description": "City and state, e.g., San Francisco, CA"
      },
      "unit": {
        "type": "string",
        "enum": ["celsius", "fahrenheit"],
        "description": "Temperature unit"
      }
    },
    "required": ["location"]
  }
}
```